**Q: When Claude for Manufacturing onboarding looks up connector options for an unsupported system, what does it check, in what order? And what if there's no web search?**

A: Step 12 of the `onboarding` skill sets the order for each system outside the four supported connectors (Microsoft 365, Oracle NetSuite, Infor M3, Autodesk Fusion). First comes the system's registry row. Next is a search for a vendor-published MCP, restricted to the vendor's domain or the vendor's docs. Last are the registry's access tier and what the `custom-connector` skill would need. Where web search is not available, Claude is told to say so and give this wording: "not in our registry — check your vendor's docs".